# Code review: tracing a Claude stream in Python

The author wanted each streamed answer, plus the per-chunk handling, visible in one OpenTelemetry trace. The client uses the Claude Python SDK in content mode, the setting that records messages on spans. SDK tracing is in beta, so attribute names can change between versions.

```python
content_client = anthropic.Anthropic(open_telemetry={"traces": {"content_mode": "content"}})
messages = [{"role": "user", "content": "Write a haiku about distributed tracing."}]

for event in content_client.messages.create(
    model="claude-sonnet-5-5", max_tokens=2000, messages=messages, stream=True
):
    with tracer.start_as_current_span("handle_chunk"):
        print(event)
```

**Comment 1: the answer will be missing from the span.** `messages.create(stream=True)` hands back raw events, so usage and stop reason are recorded but output content is not. For streams, `gen_ai.output.messages` comes only from `messages.stream()`, which accumulates the final message.

**Comment 2: `handle_chunk` will not nest under the request.** The SDK's `anthropic.messages.create` span is not current while the loop body executes. Wrap the call and the loop in one span of your own, and the chunk spans will be siblings of the request span under that shared parent.

```python
with tracer.start_as_current_span("stream_haiku"):
    with content_client.messages.stream(
        model="claude-sonnet-5-5", max_tokens=2000, messages=messages
    ) as stream:
        for text in stream.text_stream:
            with tracer.start_as_current_span("handle_chunk"):
                print(text, end="", flush=True)
```

**Comment 3: expect more output tokens than the visible text suggests.** When the model thinks before answering, `gen_ai.output.messages` holds a `reasoning` part, the span form of the thinking block, before the `text` part. Those tokens count toward `gen_ai.usage.output_tokens`. One run of this haiku prompt on `claude-sonnet-5-5` recorded 167 output tokens for 17 syllables.

**Comment 4: content mode exports prompts and responses.** They then fall under your backend's retention policy, so keep production on `metadata_only` unless your data-handling policy covers exporting prompts.